Conflicting channel services should be released or ended before an Android app switches Zoom Contact Center channels, says the lifecycle guide of the Zoom plugin in Anthropic's knowledge-work-plugins repository. That instruction closes a list that begins with a request for campaigns made with the campaign API key. The returned campaign metadata is where the app picks its channel, and the service is then reinitialized with an item built for this mode. The guide calls the flow campaign mode.